After tidying the wording of its instructions, a warehouse-inventory agent still costs nearly as much as before. Its developer had run the claude-api skill's `prompt-audit` subcommand and expected it to catch every source of waste.

`prompt-audit` has a narrower job. It examines only the prompt surface: prompts, skills and tool descriptions. Spend that comes from caching, loop structure, batching or model choice lies outside it.

The wider review is `/claude-api cost-optimize`, the holistic cost pass over Claude API usage, which covers request shape, caching, loop structure, output, batching, effort and model. It runs the prompt audit itself, as one sub-lever of input-token hygiene. The developer should use `prompt-audit` when only the prompt text is in question, and `cost-optimize` when the question is the agent's whole bill.